# Predict the outcome: five events in a `limited` environment

A cloud environment on Claude Managed Agents (beta) uses `limited` networking, which confines the sandbox to listed hosts. Its `allowed_hosts` contains only `help.example.com`, and `allow_mcp_servers` is off. Decide what happens in each case before reading the outcome.

**1. You create a session for an agent whose MCP server is at `mcp.example.com`.**
The request is rejected. With `allow_mcp_servers` off, a check at session creation requires every MCP server's host to appear in `allowed_hosts`.

**2. You create the session without that server, then add it by updating `mcp_servers`.**
This route does not avoid the check, which also runs whenever a session update changes `mcp_servers`.

**3. You attach a GitHub repository and a memory store without editing the host list.**
The agent can use both. Attached files, memory stores, and GitHub repositories stay available regardless of `allowed_hosts`. Work done by your own application, such as a support agent's order lookup, likewise needs no entry, which is why a support agent that reads its help center with `web_fetch` can manage with this single host.

**4. You set `allow_package_managers` to `true`, hoping `web_fetch` gains `github.com`.**
It gains nothing. Neither `allow_package_managers` nor `allow_mcp_servers` adds hosts for web search or web fetch.

**5. You remove a host from the environment while three sessions are in progress.**
Those sessions can hold on to the earlier limits until they end. Stop them and start new sessions after the change.